**Q: I've written plenty of proposals, and when the deadline is an hour away I just upload. A submission can be corrected later anyway, right?**

Not according to the grant-rfp-writer skill in Anthropic's small-business plugin. Its gotchas file, a list of failure modes in grant and RFP (request for proposal) work, says there is no editing a submission after the portal closes. It describes the submission as a binding commitment with certifications attached, one that obligates the organization on delivery, pricing and reporting. Because of that, the skill treats submitting without explicit approval as a failure mode in its own right. The bad example it gives is close to your habit: completing the package and uploading it because the deadline is close.